A 429 or a 500 from the Claude API does not appear as an SDK exception inside Anthropic PHP SDK middleware, the code that runs around each HTTP request. To react to an error status there, look at the returned response rather than waiting for a typed exception. You can pass that response along as is or substitute another. The behavior comes from ordering: `$next`, the closure that sends the request onward, returns a response whatever the status, and the SDK holds its typed exceptions until the whole chain has finished.